**Telling apart failed environment updates**

An HTTP 400 from `POST /v1/environments/{environment_id}`, the beta Update Environment method of the Claude API, can stand for several different problems, so the status alone does not identify the cause. Two of the possible 400 codes are `organization_on_hold` and `claude_code_key_creator_not_member`. Error handling should also allow for the API's general HTTP errors, which this method can return as well. A method-specific code is read from the response body field `error.details.error_code`.